# Troubleshooting: prompts or tool inputs are missing from stored Claude Desktop on 3P logs

**Applies to:** Claude Desktop on third-party (3P), exporting to an OpenTelemetry Collector whose `file/claude` exporter writes to `/var/log/claude-otlp/logs.jsonl`.

**Expected behavior.** Once the collector has been restarted with the exporter in place, `logs.jsonl` gains lines of OTLP JSON after someone runs a task or a Code session.

**Reproduce with a test prompt.** On the device in question, start a new task or a new Code session and send:

`Run this command: echo laptop1-capture-check`

Approve the command if Claude asks. Wait about ten seconds after the reply, then run this in a terminal on the collector's host:

```bash
grep -rohE '(prompt|tool_input)"[^}]*laptop1-capture-check' \
  /var/log/claude-otlp | sort -u
```

Every repeat of the check needs a fresh name in place of `laptop1`, in the prompt and in the search alike. Use letters, digits, and hyphens. The new name keeps lines from earlier checks out of the results.

**Reading the output.** `userPrompts` and `toolDetails` are categories of `otlpContentCapture`, the key that controls content capture.

| What you see | What it means | What to do |
|---|---|---|
| A line starting with `prompt` | `userPrompts` is on | Nothing |
| A line starting with `tool_input` | `toolDetails` is on | Nothing |
| No line for a category that you set | The check did not confirm that category | Check `otlpContentCapture`, restart Claude Desktop, and run the check again |
| The files gained no records | Nothing was stored | Check `otlpEndpoint` (the base address of the collector's OTLP/HTTP receiver) and the collector's own log |